It is late, Dev is on call for a meal-kit startup, and the paused Claude agent that drafts supplier orders has to be switched back on. He has a terminal and an Anthropic API key, and no project checked out.

One curl command does it. The agent runs as a Managed Agents deployment (a configured instance of an agent), and the Claude API's beta Unpause Deployment endpoint takes a POST with no body. Dev sets `DEPLOYMENT_ID` to the deployment's identifier and `ANTHROPIC_API_KEY` to his key, then runs:

```bash
curl https://api.anthropic.com/v1/deployments/$DEPLOYMENT_ID/unpause \
    -X POST \
    -H 'Content-Length: 0' \
    -H 'anthropic-version: 2026-10-21' \
    -H 'anthropic-beta: managed-agents-2026-04-01' \
    -H "Authorization: Bearer $ANTHROPIC_API_KEY"
```

The key travels as a bearer token, and `Content-Length: 0` marks the empty body. This form targets `api.anthropic.com`; Claude Platform on AWS and Google Cloud (Anthropic managed) use different URLs and authentication.